An open-source maintainer wants a separate setup on Anthropic's infrastructure for a new documentation project, and he wants to retire one he made for last year's release. He uses Claude Desktop's Code tab and can't find where these setups are managed.

They are cloud environments, and adding, editing, and archiving them all start in the environment selector, the control for choosing where Claude runs.

* To add one, open the **New environment** dialog, then select **Cloud** if the dialog asks where the environment runs.
* To edit or archive one of your own environments, hover over it in the selector and click the gear icon.

He creates the documentation environment through **New environment**, then hovers over last year's entry and clicks its gear icon to archive it. Sessions in the new cloud environment continue in the background even if he closes the app.